Trying out new seat assignments while the live floor plan stays untouched is possible through Claude for workplace teams that hold Robin's planning permissions. The assignments go into a draft on the building's floor plan. Before publishing, the team can see exactly what would be different, including bookings that would be cancelled, and can bring in collaborators as reviewers. Publishing happens when the team is ready. In the Robin (Workplace) integration, this is known as scenario planning.